AI Fluency for Scientists (beta), a Claude Academy course, states a key takeaway on disclosure. Before you submit work that AI helped with, read the AI policy of the journal or funder yourself. Disclose what the policy asks for, in the place it asks for it. You are responsible for the content, however it was made.